**Oversized content: three content types, three outcomes**

Oversized content is handled differently by type on a self-hosted Claude Managed Agents server. Long text in a custom tool result is cut, and no warning appears, so return only what the agent needs. Large documents and search results can end the session, so keep them small enough for the model's context window. An MCP tool result over the 8 MiB limit is refused, and the model reads an error where the result would have been.